**`workflow_run.status_running` as the latest status event**

`workflow_run.status_running` is one of four Claude Managed Agents (beta) events that give a workflow run's state when you rebuild it from session events; the others are `workflow_run.created`, `workflow_run.status_idle`, and `workflow_run.status_ended`. It can mislead in one case: a run paused after an interrupt might still show as running. A run that has no status event yet hasn't started running. For progress through the run's phases, use `workflow_run.phase_started` and `workflow_run.phase_ended`.